Tobias, a data analyst at an airline, wants one spreadsheet row per incident so that he can run his own calculations. His first request returns only part of the set, and he needs the rest.

The PagerDuty endpoint for this is `POST /analytics/raw/incidents`, which returns per-incident rows with derived metrics. Like the other analytics endpoints, it is available on some plan tiers only. The pagerduty-api skill in Anthropic's claude-tag-plugins repository notes that it is cursor-paginated: each response carries a marker that tells the next request where to continue. Tobias takes the response's `last` value and passes it back as `starting_after` in the next request body:

```json
{"starting_after":"<last value from the previous response>"}
```

The cursor goes in the body of the POST. Repeating this step with each new `last` value brings the following rows.